**What Claude Code can do after `/pr`**

`/pr`, followed by a pull request URL, loads that pull request into Claude Code. Once it is loaded, Claude Code can do four kinds of work with it:

- produce a focused review
- draft review comments
- verify a specific concern
- summarize the pull request

A question such as "is the error handling solid?" is an example of asking it to check one concern. The GitHub CLI has to be authenticated beforehand, which takes a single run of `gh auth login`.